Does a 1M-token context window on Claude Opus require a version 5 model? It does not. Three earlier Opus models are still Active and recommended on the Claude API, and each combines 1M tokens of context with 128K tokens of max output. In ascending order they are Claude Opus 4.6, Claude Opus 4.7 and Claude Opus 4.8. The aliases to send as model IDs are `claude-opus-4-6`, `claude-opus-4-7` and `claude-opus-4-8`, typed exactly, because incorrect IDs cause API errors.